**Q: New admin here. Claude Code has both "managed settings" and a "managed CLAUDE.md". They sound like the same thing to me. What's the difference?**

They do different jobs. Managed settings are for technical enforcement. The Claude Code client applies those rules itself, regardless of what Claude decides to do; `permissions.deny`, which blocks specific tools, commands, or file paths, is one example. A managed CLAUDE.md is an organization-deployed file of instructions that gives behavioral guidance. It shapes how Claude acts, but it is not a hard enforcement layer. To choose between them, ask whether the rule must hold no matter what Claude decides. If so, configure it in managed settings. If it describes how you want Claude to work, such as code style, write it in the managed CLAUDE.md.